Update Session Resource is a Claude API endpoint in the Managed Agents beta. It is called as `POST /v1/sessions/{session_id}/resources/{resource_id}` and modifies a resource that is already attached to an agent session. The HTTP method is POST, and the path names both the session and the resource within it.

```
POST /v1/sessions/{session_id}/resources/{resource_id}
```